**Q: Pages Router plus Zoom Video SDK: how do I keep SSR from touching the video code?**

Load the video component dynamically with server-side rendering (SSR) disabled. The Zoom Video SDK uses WebAssembly and must run client-side only, so the Pages Router example in the Zoom plugin (a partner-built Claude plugin in Anthropic's knowledge-work-plugins repository) has `pages/video.tsx` bring in its component through `next/dynamic` with `ssr: false`:

```tsx
// pages/video.tsx
import dynamic from 'next/dynamic';

// Dynamic import to prevent SSR issues
const VideoComponent = dynamic(() => import('../components/Video'), {
  ssr: false,
});

export default function VideoPage() {
  return <VideoComponent />;
}
```

The page itself does not import `@zoom/videosdk`. It only renders `VideoComponent`, which is loaded from `../components/Video`.